**`user_profile.program_status_updated` is not one event per change**

`user_profile.program_status_updated`, the Claude Platform webhook event about a customer's Enterprise Frontier Safeguards (EFS) status, doesn't map one-to-one onto status changes. A single change might produce several events, each with a different top-level `id`. An event might also arrive with no visible change in `programs.efs` (`Programs.Efs` in C# and Go), the user profile field that holds the customer's EFS status.